**Q: I removed a tool from my runner earlier in the run. If I edit the message history so the removal message is gone, the tool comes back, right?**

It doesn't. In the Anthropic TypeScript SDK, a tool removed with `BetaToolRunner.removeTools()` stays removed whatever happens to the message history later. Although the `inline-tools-2026-09-15` beta sends tool changes to the model as messages, rewriting those messages won't make the tool runner run the tool again.

To bring the tool back, pass it to `addTools()` again:

```ts
runner.removeTools(queryDatabaseTool);
// later
runner.addTools(queryDatabaseTool);
```

Both methods need the runner created with `betas: ['inline-tools-2026-09-15']`, because it doesn't add that beta for you.